# Decision guide: should you log out to fix a 401 in Claude for M365?

A 401 in the Claude for M365 Office add-ins, connected through an LLM gateway or a cloud provider, signals an invalid or expired auth token. On gateway, Microsoft Foundry, and Vertex AI with `gcp_base_url` connections, the error tells you to try again and contact the administrator. It adds a suggestion to sign out and back in when a new sign-in could bring a new token or key, as with Microsoft Entra ID or Google sign-in. Outlook can swap the try-again sentence for one about which models Outlook needs.

**Hold off at first, whatever the error says.** Logging out deletes saved Outlook conversations, and it cannot clear a 401 while the connection details and the sign-in stay the same.

**Run the checks.** Gateway users confirm the token with IT. On a direct-cloud connection (Bedrock, Vertex AI or Foundry direct), verify three things:

- The user's Entra ID account is in the assigned group.
- The account is assigned to the enterprise application, if that application requires assignment.
- The OIDC trust or OAuth client is configured correctly.

**Log out and sign in again in cases such as these:**

| Situation | Why it helps |
| - | - |
| IT issued a new token, key, or URL that a bootstrap endpoint can't apply for you | The connection details changed, and the add-in needs the new ones. |
| Google sign-in with `gcp_base_url`, the gateway's policy allows the user, and the error continues | Signing in fetches a new Google token. |
| Entra ID sign-in, the checks found nothing, and the error continues | The add-in renews this sign-in silently and might no longer be able to. |

In the Entra ID case, select Authorize access after logging out if it appears, then select Continue on the form for your connection type.